Lena's team has the address of its LLM gateway, the service that forwards Claude Code's requests to the model provider. What she can't decide is how each engineer's key should reach Claude Code: some want to paste a fixed value, and others already fetch keys with a script.

Claude Code offers three ways to authenticate each request to the gateway:

* `apiKeyHelper` is a setting that runs a command to fetch the key, which suits the engineers with a script.
* `ANTHROPIC_AUTH_TOKEN` holds a static key and sends it as `Authorization: Bearer`.
* `ANTHROPIC_API_KEY` holds a static key and sends it as `x-api-key`.

For a static key, Lena picks the variable that matches the header her gateway reads. One of the three is required unless developers sign in with their company accounts.